The CNC furniture workshop's toolpath agent has to run beside the shop's own software, on a computer on the factory floor. Its developer began hand-writing a permission list for that computer: fetch a job, confirm receipt, report that it is alive, halt the job, send back the outcome.

Those five needs correspond to one AWS IAM action on Claude Platform on AWS. `ProcessEnvironmentWork` authorizes a self-hosted sandbox worker to poll for environment work items, acknowledge them, send heartbeats, stop them and post results. The managed policy `AnthropicSelfHostedEnvironmentAccess` already includes the action, so attaching that policy to the floor computer's role gives it these permissions.

Only principals that run self-hosted environment workers should be granted `ProcessEnvironmentWork`. The workshop's quoting website and office staff roles are not workers and should not get it.